A newly hired engineer who holds the organization developer role on Claude Platform has no access to a team's additional workspace until someone explicitly adds them, and the same is true for an organization user. Colleagues with the organization admin or organization billing role skip that step. An admin is already Workspace Admin everywhere, and a billing member already has Workspace Billing everywhere. This automatic carry-over from the organization level to the workspace level is called role inheritance, and only those two organization roles have it.